After a restart, a data-cleaning worker at a market research firm reattaches to its running agent and prints some replies twice. The developer fetches past events and listens for new ones, with nothing to detect overlap.

Claude Managed Agents (beta) events in the history have IDs, and the Python SDK reconnect pattern uses them to remove duplicates:

```python
with client.beta.sessions.events.stream(session.id) as stream:
    history = client.beta.sessions.events.list(session.id)
    seen_event_ids = {past_event.id for past_event in history}

    for event in stream:
        if event.type == "event_start" or event.type == "event_delta":
            continue
        if event.id in seen_event_ids:
            continue
        seen_event_ids.add(event.id)
        match event.type:
            case "agent.message":
                for block in event.content:
                    if block.type == "text":
                        print(block.text, end="")
            case "session.status_idle":
                break
```

The open stream buffers while `events.list` runs. Delta previews are not enabled on this connection, and the loop skips their types, `event_start` and `event_delta`, before checking any ID. Each unseen ID joins `seen_event_ids`.